A contractor kicks off a long Claude Code cloud session from her desk, then has to catch a train. She wants to check progress on the way without opening her laptop.

The Claude mobile app, available for iOS and Android, lets her monitor Claude Code cloud sessions from her phone. Cloud sessions persist across devices, so a task started on the laptop is ready to review on the phone later. Cloud sessions are available on Pro, Max, Ultra, and Team plans, and for Enterprise users whose seat includes Claude Code.

To get the app without searching a store, she types this in the Claude Code CLI:

```text
/mobile
```

The command shows a QR code for claude.ai/mobile. That address opens the right app store for her phone, where she installs the app.